Priya keeps scrolling to the newest messages on a long pull request, looking for a fresh explanation of why her data pipeline change isn't cleared to merge. No new message ever arrives.

Claude Approvals reports its result in two places, and neither is a stream of new posts. The first is the **Claude Approvals** check, in the list of checks at the bottom of the **Conversation** tab. The text beside its name is called the title, and it gives the approval status, such as **Waiting on human review from any person (1/2)**.

The second is Claude's comment in the conversation, which gives the reasons for the result. Approvals edits that same comment whenever the result changes, so it stays where it first appeared. Priya should scroll up to Claude's original comment to read the current reasons.